A platform engineer's Python agent hands migration work to helper agents, and one occasionally freezes. After he raised the idle limit for streams, frozen helpers took noticeably longer to be cut off, and he wonders why.

Claude Code's stall watchdog for subagents is `CLAUDE_ASYNC_AGENT_STALL_TIMEOUT_MS`, and its default depends on the stream watchdog, which aborts requests whose response body stops streaming. While the stream watchdog is on, the stall default equals `CLAUDE_STREAM_IDLE_TIMEOUT_MS` plus 5 minutes. That totals `600000` milliseconds unless the idle variable is raised, as it was here. With the stream watchdog off, the default is `600000`. Before Claude Code v2.1.257, it was always `600000`.

To choose a value himself, he sets it in the Python Agent SDK:

```python
from claude_agent_sdk import ClaudeAgentOptions

options = ClaudeAgentOptions(
    env={"CLAUDE_ASYNC_AGENT_STALL_TIMEOUT_MS": "120000"},
)
```